Porting a recipe-submission bot from Python to TypeScript went smoothly until the first run. The bot, which uses `claude-haiku-5-5`, could no longer enter text into forms, and several other actions its author had written seemed not to exist. Her class named the typing action `type` and defined most actions as arrow-function fields, her team's usual style.

Both habits clash with the browser toolset in the Claude TypeScript SDK (beta). A custom driver subclasses `BetaAbstractBrowserToolset20260801` and overrides members, the individual browser actions. In TypeScript the `type` member has to be spelled `type_`, with a trailing underscore. Members also have to be ordinary class methods, since the SDK looks for them on the prototype. Any member the driver doesn't implement is sent to the API as disabled, unless the class overrides `execute`. The fix is to rename `type` to `type_` and rewrite each arrow-function field as a method.